Lift status at a ski resort lives in control-room software on the resort's own network, and a developer wants a Claude agent to tell guests which lifts are open. In Claude Managed Agents this is a job for a custom tool, the client-side kind of tool that your application executes. Anthropic does not run it.

The session emits an `agent.custom_tool_use` event holding the tool's inputs. The resort's backend checks the event's `evaluated_permission`, runs the lookup if the call is allowed, and replies with a `user.custom_tool_result`. The session continues once every blocking call is resolved. With async tools it can stay `running` in the meantime.

```json
{
  "type": "custom",
  "name": "get_lift_status",
  "description": "Read whether a lift is open. Changes nothing.",
  "input_schema": {
    "type": "object",
    "properties": {
      "lift": { "type": "string", "description": "Lift name" }
    },
    "required": ["lift"]
  },
  "permission_policy": { "type": "auto" }
}
```